**Does Anthropic's Terraform provider work when we use Claude through AWS or Google Cloud?**

*I assumed `anthropics/anthropic` was useless to us because we reach Claude through cloud platforms. Is that right?*

No, although coverage depends on the platform. The Claude Platform Terraform provider, which is in beta, manages organization resources (such as workspaces and service accounts) and Claude Managed Agents resources (such as agents and vaults). On Claude Models on Google Cloud (Anthropic managed) and on Claude Platform on AWS, you can manage many of these resources, so confirm that the types you need are among them. For Claude Managed Agents on Amazon Bedrock, the provider manages three things: agents, memory stores, and memories.